Claude Opus 4.8 code-review prompts should be tuned through iteration against a subset of your evals or test cases. The purpose is to validate that a wording change produces gains in recall, the share of real bugs that get reported, or in F1 score, which combines recall with precision. This applies to changes such as asking Claude Opus 4.8 to report every issue it finds or giving it a concrete reporting threshold.